**Q: I'm running the eval improvement loop on a colleague's Claude app. She asked for one specific fix, but I doubt it will move the score measurably. Skip it?**

Run it. The general rule in eval hill-climbing is to spend a round only on a change the eval can see. A change whose effect is smaller than the noise floor (the amount the score moves by chance between runs) ends up kept or reverted largely by luck, whether an analyzer subagent proposed it or you wrote it yourself.

A fix that the user asked for by name is the exception: it still gets its round. If you expect the result to land inside the noise floor, say so in that round's status message.